Kwame, a backend developer, logged in to his Claude app with his work Google account and chat worked fine. Then a command in one of his Code sessions failed to reach Google Cloud, and he searched the disk for a credentials file that he assumed the app had created.

No such file is written. With in-app Google sign-in, Claude Desktop on 3P with Google Cloud's Agent Platform (formerly Vertex AI) writes no credentials file and doesn't set `GOOGLE_APPLICATION_CREDENTIALS`. Commands in Code sessions don't use the app's sign-in, and neither do hooks or MCP servers that run on the device. They use the user's own `gcloud` credentials, if there are any, so Kwame should check whether he has those.

Versions before Claude Desktop 5.1231.0 did write the refresh token to a `.gcp-credentials.json` file in each session's folder.